**Decision guide: does GitHub SEO Skill by Devkind match the job?**

A developer browsing plugins in the Claude marketplace can compare the task at hand with what the listing for GitHub SEO Skill by Devkind says it covers. The plugin is an Agent Skill for GitHub SEO, that is, search engine optimization for work hosted on GitHub.

*The repository needs a review.* A repo audit is the first item that the listing names.

*The README should be prepared for search.* The listing includes a "search-ready README," referring to the introductory file of a repository.

*The project is about to be published.* Two listed items relate to this stage. One is a pre-publish secret scan, and the other is launch order.

*The project is to be submitted to an MCP registry.* MCP (Model Context Protocol) registry submissions are the last of the five items in the description.

*The question is who stands behind the plugin.* Its maker is Devkind, whose name is also part of the plugin's title. The marketplace marks it as Anthropic verified.

A task outside those five areas is not among the things that the listing claims for this Agent Skill.